**Why the session stream shows no subagent text as it is generated**

A client opts into `event_deltas[]` on the session-level stream of a Claude Managed Agents (beta) multiagent session and sees the coordinator's text forming, but nothing from subagents. That is the expected result whatever parameters are passed, since this stream previews just the primary thread. A subagent's partial text is available at `GET /v1/sessions/{sid}/threads/{tid}/stream`, the stream for its own thread, with the opt-in applied there. Previews are scoped to the thread that produces them.